**The contact query in Common Room's account-research skill**

The `account-research` skill in the Common Room plugin lists an account's contacts through a second `commonroom_list_objects` call, made on Contact with `companyWebsite` `eq` the domain. Results are sorted descending by a contact lead score (`ls_*`) where the workspace has one, and otherwise by `latest_activity`. Claude is told to check the LeadScore list when choosing the score, because organization scores also appear. The call uses a limit of 5–10 and requests these properties:

```
title
leadScores
jobChangeDate
previousCompany
recentActivities
```